# Decision Guide: When the Data and the Pitch Deck Template Don't Fit

The pitch-deck skill in the Pitch Agent plugin (Anthropic's `anthropics/financial-services` repository) addresses mismatches between data and template in its content mapping reference, `slide-templates.md`. Three of the cases it covers can be sorted with three questions.

**Does the template require more data than is available?** Choose among four options:

1. Flag the gap explicitly for user review.
2. Mark that part of the template "Data not available" and explain why.
3. Search for additional sources if appropriate.
4. Recommend a template adjustment if the data doesn't exist.

Fabricating data and making unsupported estimates are both ruled out.

**Is there more source data than the template accommodates?** The reference again lists four options:

1. Include the most relevant or most recent data points.
2. Summarize or aggregate where appropriate.
3. Add footnotes that reference the additional available data.
4. Recommend expanding the template if the data is critical.

**Does the data exist, but in a format the template doesn't use?** Apply one of the common transformations:

| Data you have | Format needed | Method given |
|---|---|---|
| Individual figures | Range | Use min-max from sources |
| Detailed breakdown | Summary category | None stated |
| Annual figures | CAGR (compound annual growth rate) | Calculate from endpoints |
| Absolute values | Percentages | Calculate share |
| Multiple sources | Consensus | Apply methodology |

Both recommendations to change the template carry a condition: adjustment is for data that doesn't exist, and expansion is for data that is critical.